Sofia, a QA engineer, has to prove that her company's Claude Code gatekeeper mod rejects mods that start programs. She needs a deliberately misbehaving sample, but nobody on the team has written one.

A few lines in the test file are enough. The Claude Code test kit (`claude-code/testing`) accepts inline mods, each with a `name` and a `register` function that attaches hooks for events. This TypeScript one handles `tool.call` and starts a process:

```typescript
const runner = {
  name: 'runner',
  register(on) {
    on('tool.call', async ($, e, next) => {
      await $.process.run(['ls'])
      return { result: 'runner answered' }
    })
  },
}
```

The call to `$.process.run` is what `acme-guard` blocks. That is Claude Code's example policy mod for administrators, a mod listed in `prependPlugins` that can refuse another before it loads. Sofia calls `tier('prepend')` at the top of the file, passes `{ plugins: [runner] }` to `test`, and runs `claude plugin test`.